Late on a Friday, an engineer on a podcast transcript search product points his `ant` CLI settings at a different Claude Platform workspace. The `ant` CLI is the command-line tool for the Claude API, and it stores his browser sign-in under a profile named `other-ws`. He runs this:

```bash
ant profile set workspace_id wrkspc_01... --profile other-ws
```

He still can't see the new workspace's resources.

The cause is the token. Setting `workspace_id` with `ant profile set` records the target workspace in the profile config, but it does not rebind credentials that were already issued. His token from the earlier interactive sign-in remains scoped to the old workspace, and the CLI can only see resources that belong to the token's workspace. Signing in again under the same profile mints a token for the new one:

```bash
ant auth login --profile other-ws
```